Halfway through a spreadsheet of holiday-season hires, a florist delivery company's invitation script starts failing with 400. Hardly anyone has accepted yet, so the developer believed plenty of room remained.

The company's Claude Enterprise (claude.ai) plan draws members from a finite pool of purchased seats. On such a plan, an invite consumes a seat while it is `pending`, before the recipient accepts. Once no seat is free, the Admin API's `POST /v1/organizations/invites` fails with a 400 error; it does not purchase a seat.

Three events put a seat back in the pool: the invite is withdrawn, the invite expires, or the member is removed later. The developer lists invites with `GET /v1/organizations/invites`, withdraws pending ones that are no longer wanted with `DELETE /v1/organizations/invites/{invite_id}`, removes last season's departed staff, and resumes the spreadsheet.